Perplexity Computer is the name of a plugin listed in the Claude marketplace. Its job is handing off Claude dashboards to Perplexity Computer, a Perplexity product, so that the user can keep building on them there. The listing sums up the plugin in one line: "Hand off Claude dashboards to Perplexity Computer and keep building on them".